**We use Okta, which checks the port on redirects. What do I register so Claude Code in the terminal can sign in?**

For an identity provider that also matches the port, such as Okta, the Claude Code terminal's redirect URI includes it:

```
http://127.0.0.1:53180/gateway-sign-in/callback
```

Replace `53180` with your organization's **Redirect port**. If your **Redirect host** is `localhost`, use `localhost` in place of `127.0.0.1`, as in `http://localhost:53180/gateway-sign-in/callback`. Add the URI to the application that you registered for the same sign-in in Claude Desktop, and keep the Desktop URI too. It is needed when developers sign in through your identity provider to a gateway or Amazon Bedrock proxy, or with in-app Workforce Identity sign-in.